HIPAA eligibility does not extend to Claude Managed Agents, which is in beta. The ineligibility applies to all Managed Agents sub-features. Among them are dynamic workflows, the feature that lets an agent write programs that run many agents and combine what they return, and workflow runs, which are the executions of those programs. No exception is attached to the HIPAA status.